A `message` entry in `usage.iterations`, the per-iteration usage breakdown of the Claude beta Messages API, represents a model sampling iteration. The turns of a server-side tool use loop are an example. These entries serve two purposes. The last `message` entry lets a developer calculate the context window size, and the series of entries shows how tokens accumulate across server-side tool use loops.

```
BetaMessageIterationUsage object
  type: "message"
```